`claude mcp add --web`, the Claude Code command for adding a remote MCP server to a claude.ai account as a connector, hands the last step over to claude.ai. Once the command has been run, Claude Code usually opens claude.ai in the user's browser, or it prints a link. Either way, the user finishes adding the connector there. This behavior is described in the claude.com changelog entry of Dec 3, 2026.